"This workspace already has a different external key attached." is the message Anthropic shows when a second customer-managed encryption key (CMEK) is attached to a workspace that has one already. The attempt is refused because a workspace's key can't be replaced. To use a different key, create a new workspace and attach the key to it.